**Product asked for a "strictness dial" on our Claude-based content filter. How would I build one?**

Have Claude assign each message a risk level instead of a single yes/no verdict, then decide in your application what happens at each level. Several levels (for example no, low, medium and high risk) let the system respond differently by severity, and that mapping from level to action is what controls how aggressive your moderation is.

A typical arrangement blocks queries automatically when Claude deems them high risk, and flags users who accumulate many medium-risk queries for human review. To tighten or loosen the filter, change which levels trigger an automatic block and which lead to a reviewer. A binary verdict offers only two outcomes, so it has no middle tier to route this way.